`deny`, as the `evaluated_permission` of a custom tool call in Claude Managed Agents (beta), places two prohibitions on the client. The tool must never be run for that call, and no answer may be sent for it. In the Anthropic Java SDK this means the code does not send a `BetaManagedAgentsUserCustomToolResultEventParams` event, the event that normally returns custom tool output to the session. The value differs from `ask`, where the client confirms the call before running the tool.